Twelve to fifteen slides is the length set for the firm-branded PowerPoint presentation of an investment proposal to a prospective client. Two companion pieces go with the deck: a PDF version to leave behind and a single-page summary for the follow-up email. Those three outputs are what Anthropic's investment-proposal skill, part of the meeting-prep-agent plugin in the GitHub repository anthropics/financial-services, is written to produce.